Three percentages, 10%, 5%, and 2.5%, determine what cached input costs relative to a Claude model's base input price. The 5% rate covers Claude Sonnet 5.5 and 5.6 along with Claude Opus 5.5 and 5.6. The lowest rate, 2.5%, covers Claude Mythos 5.1 and 5.2 along with Claude Fable 5.1 and 5.2. Any model outside those eight falls under 10%. The charge these shares define is the prompt cache read.